A property-management assistant freezes halfway through booking a repair. No error appears, and the developer cannot tell what it is waiting for. The app uses Claude Managed Agents (beta), where a session can be held up by a tool call that needs an answer from the application, such as a custom tool call (one the app runs in its own system) or a confirmation request.

When such a call is still waiting and the session has nothing else to do, it emits a `session.status_idle` event whose `stop_reason.type` is `requires_action`. The field `stop_reason.event_ids` lists the calls still waiting. The developer matches those IDs to the tool call events and answers each: a `user.tool_confirmation` for a call awaiting approval, and a `user.custom_tool_result` for an allowed custom tool call. If both the calendar lookup and the contractor booking are listed, both need answers, because the session continues once every blocking call is resolved.